**Q: Floot plugin: can I see the app before it goes live?**

Yes. Floot's Claude marketplace listing says a live preview of the app updates while Claude works, so you can watch the app change during the build. Publishing is the step that follows, and the listing leaves the timing to you: "A live preview updates while Claude works, and you publish when it looks right." The plugin's tool list has names that match both stages. `get_preview_url` and `navigate_preview` refer to the preview, while `publish_app` and `get_publish_status` refer to publishing. Floot says the app goes online as a web app at its own address.